**Q: Our self-hosted runner dropped a session halfway through `/code-review`. It was clearly still working! We're on Claude Code v2.1.304. What happened?**

Your version falls in an affected range. From Claude Code v2.1.299 through v2.1.308, the self-hosted runner released a session once the startup timeout (`--startup-timeout-min`, 15 minutes by default) passed without a `user` or `assistant` message, and it did so even in the middle of a turn. A turn such as `/code-review` could lose its slot that way.

Update to v2.1.309 or later, and do it in two places: the runner itself and the child binary, which is the Claude process the runner starts for each session. This applies to self-hosted environments, in public beta on Team and Enterprise plans.